Two kinds of traffic leave a patent-search tool for the Claude API. A nightly job tags new filings for the company's own index, and a daytime path answers questions for customers who will pay for that usage themselves. Only the daytime requests send `billing_policy`. The developer maintains one shared HTTP client and wonders which calls need changing.

The daytime path uses Linked billing, which lets customers pay through their own Claude organization and is available on the Claude API in beta. The rule depends on a single parameter. Any request that sends `billing_policy` must include this beta header value:

```
user-profiles-billing-2026-10-01
```

A request without `billing_policy` doesn't need it. The nightly tagging job can stay as it is, and the client adds the header at the point where it attaches `billing_policy` to a request.